The international-expansion skill in Anthropic's employment-legal plugin instructs Claude to record the outside-counsel briefing request in the expansion tracker, a file of open items that persists across sessions. The request goes in as a single open item, with the owner set to Outside Counsel, the status set to open, and the full briefing agenda placed in the questions field. If the team has asked about the jurisdiction before, the briefing is still sent, because it is then "a currency check, not a first contact."